WP Repo Standard, a WordPress-focused plugin in the Claude marketplace, names five things that it provides. According to its listing, these are automatic versioned releases, a deploy switch, linked issues, a protected main branch and WordPress skills for Claude. The listing gives them alongside the plugin's three jobs: starting a plugin from wordpress-plugin-boilerplate, bringing an existing repo up to that standard, and getting a plugin through WordPress.org review.